**Help-desk ticket: "The project is deleted, but its task ran this morning"**

*Request.* A colleague at a Claude Enterprise organization writes: "Our admin deleted my team's claude.ai project yesterday. Today a scheduled report from it still ran, a spreadsheet it generated is still on my laptop, and I can open one of the chats. Did the delete fail?"

*Reply.* The admin used Delete project in the Compliance API, your project was in the new projects experience, and the call returned 200. That status means the project itself is gone. What you describe matches content that the call can leave.

- **The report.** The delete ends some of a project's scheduled tasks, but others can go on running. The user who owns a task can delete it in claude.ai, so if this one is yours, you can remove it there.
- **The spreadsheet.** Files that the project's sessions left on users' computers stay where they are, as do files on self-hosted runners. Artifacts that the sessions published also remain.
- **The chat.** Some chats can outlast the project. If the project was upgraded from a classic project and the chat's cloud session was deleted, the chat stays and its messages can still be retrieved, but it may stop accepting new messages. The admin can remove it with the Delete chat endpoint.

One item you may not have seen: some of the project's remote sessions can remain too. The delete response does not name the chats that it affected, so please send the admin a list of any chats you want removed.